**Choosing one subagent system prompt flag in Claude Code**

Anyone appending to the subagent system prompt from the Claude Code command line has two similarly named flags available and must pick just one per command. Supplying the two together makes Claude Code print `Error: Cannot use both --append-subagent-system-prompt and --append-subagent-system-prompt-file. Please use only one.` The fix is to keep a single flag, either `--append-subagent-system-prompt` or its counterpart `--append-subagent-system-prompt-file`, and drop the other.